**Q: I assumed the path would be `/v1/organizations/groups`. Wrong guess?**

Yes. In the Admin API, Claude Enterprise groups appear under the path name `rbac_groups`. The write operations are:

```
POST   /v1/organizations/rbac_groups                   create a group
POST   /v1/organizations/rbac_groups/{rbac_group_id}   rename a group
DELETE /v1/organizations/rbac_groups/{rbac_group_id}   delete a group
```

Creating and renaming both use `POST`. The difference is the `rbac_group_id` at the end of the path, which targets an existing group. All three calls need an Enterprise Admin API key with the `write:rbac_groups` scope.

The organization type matters as well. Group endpoints exist for Claude Enterprise (claude.ai) only, and a Claude Console (Claude Platform) organization can't use them.